**Ten-minute, developer-scoped access for a CI job**

To let tokens from a registered issuer act as an Anthropic service account in one workspace, with the `workspace:developer` scope and a 600-second token lifetime, an administrator writes a workload identity federation (WIF) rule. Creating it takes an `org:admin` OAuth token, since the Claude Admin API turns API keys away here. Given an existing service account `sa` and issuer `issuer`, and with the token-matching conditions omitted, the Python SDK (releases from August 26, 2026 on) does it through `federation.rules.create()`:

```python
client.beta.organization.federation.rules.create(
    name="gha-deploy", issuer_id=issuer.id, match={...},
    target={"type": "service_account", "service_account_id": sa.id},
    workspace_id="wrkspc_...", oauth_scope="workspace:developer",
    token_lifetime_seconds=600,
)
```